**Claude Team plan for organizations covered by HIPAA**

The Claude Team plan has no HIPAA-ready configuration and no Business Associate Agreement (BAA), so a HIPAA-covered organization on Team should keep protected health information (PHI) out of Claude entirely. Team remains usable for everything else, including grant writing, board reports, policies and de-identified program summaries. When PHI is central to the work the organization wants help with, the next step is to contact Anthropic's sales team about Enterprise.